**How an MCP client learns what a server offers**

A client that connects to many different Model Context Protocol (MCP) servers needs a uniform way to find out which protocol versions each one speaks and which capabilities it has. The proposal "Make MCP Stateless" (SEP-2575, created 2025-06-18) removed the initialization handshake and gave this job to a dedicated discovery RPC named `server/discover`, which also reports other server metadata. The proposal has Final status on the Standards Track, but later protocol changes are not reflected in it; check the current specification before relying on its details.